**The cost of silencing prefix errors**

Output token counts can climb when Claude Fable 5.2 proceeds without thinking blocks that were dropped after a history edit. For that reason, dropping is a temporary measure for the period in which the edits are being removed from the code, and returning an error is the default. Production monitoring should cover either the 400 responses or the entries in `input_transformations`. The setting in question is `prefix_mismatch_behavior`: `"error"` by default, or `"drop_block"` with the `thinking-binding-controls-2026-08-01` beta header.